A help desk technician has a ticket from an engineering team. Everyone there has a Microsoft 365 subscription, yet Claude runs inside Excel on most laptops and not on two that have gone a long time without updates.

The Excel build is the first thing to check. The Claude for Excel add-in requires SharedRuntime support, and it does not run on older builds of Microsoft 365 Excel that are below the SharedRuntime threshold. A subscription alone is not enough.

On Windows, the supported builds are 16.0.13127.20296 or later with a Microsoft 365 subscription. On Mac, Excel must be version 16.46 or later and build 21011600 or later, and the computer needs macOS 13.3 or later. If the two laptops fall short, the technician can update Excel or point those users to Excel on the web, which is also supported.